A developer on a scheduling assistant asked for full conversation text on his trace destination, yet the spans arriving from the Claude API contain no prompts. The `user.id` attribute is absent too, while spans from his own application's Anthropic SDK client look as configured.

One documented cause is worth checking. In OpenTelemetry tracing for the Claude API, each destination has a content mode, either Metadata only or Full content. When an organization has a HIPAA or FERPA data-handling restriction with Anthropic, its destinations export metadata alone, whichever mode is selected.

Under such a restriction, destinations also omit three further items:

* `user.id`
* the `custom_id` of batch requests
* refusal categories

Changing the destination's mode won't bring any of this back. Spans emitted by the SDK aren't affected by the restriction, which explains why they can differ from the API's spans.